**Code review: positional arguments in the beta organization API (Anthropic TypeScript SDK)**

The pull request wraps several beta methods under `client.beta.organization`, where `client` is the SDK client and `params` is each request's parameters object.

```ts
const org = client.beta.organization;

await org.rbacGroups.members.remove(rbacGroupID, { ...params });        // 1
await org.plugins.versions.download(pluginID, { ...params });           // 2
await org.plugins.installationSettings.remove(pluginID, { ...params }); // 3
await org.plugins.versions.list(pluginID, { ...params });               // 4
```

**Line 1 needs a fix.** Removing someone from an RBAC (role-based access control) group is `remove(userID, { ...params })`. The first argument is the user, although `members.list` and `members.add` start with the group. The request is DELETE /v1/organizations/rbac_groups/{rbac_group_id}/members/{user_id}, and a `BetaDeletedRBACGroupMember` comes back.

**Line 2 needs a fix.** The signature is `download(version, { ...params })`, which fetches GET /v1/organizations/plugins/{plugin_id}/versions/{version}/content as a `Response`. Its sibling `retrieve(version, { ...params })` also starts with the version, uses the same path without `/content`, and returns a `BetaPluginVersion`.

**Line 3 needs a fix.** Both `remove(target, { ...params })` and `update(target, { ...params })` start with the target, the last segment of /v1/organizations/plugins/{plugin_id}/installation_settings/{target}. The former is a DELETE returning `BetaDeletedPluginInstallationSetting`, and the latter is a POST returning `BetaPluginInstallationSetting`. Among the installation settings methods, only `list(pluginID, { ...params })` starts with the plugin ID. It is a GET on /v1/organizations/plugins/{plugin_id}/installation_settings that returns `BetaPluginInstallationSettingsPageCursor`.

**Line 4 is correct.** It sends GET /v1/organizations/plugins/{plugin_id}/versions and returns `BetaPluginVersionsPageCursor`. The plugin ID also leads in `versions.create(pluginID, { ...params })`, a POST to that path returning `BetaPluginVersion`.

In all four lines, the correct positional argument is the last placeholder in the path.